`content_block_delta` belongs to Messages API streaming and is not the delta type of Claude Managed Agents previews (event deltas, beta). A previewed `agent.message` opens with a single `event_start` and continues with `event_delta` events only, each holding a delta like this:

```json
{"type": "content_delta", "index": 0, "content": {"type": "text", "text": "Here is the summary"}}
```

Content blocks get no start or stop events, and the previewed event has no stop event either. The difference is deliberate, so Messages API accumulator code does not carry over unchanged.